When a data subject access request (DSAR) arrives, the work is to verify, locate, assess exemptions and draft a response letter; Anthropic's privacy-legal plugin from claude-for-legal walks through those steps with `/privacy-legal:dsar-response`. When the need is a privacy impact assessment (PIA) that follows the team's own house format, with structured intake, risk analysis, regulatory classification and a recommendation, the same plugin produces it through `/privacy-legal:pia-generation`.

```
/privacy-legal:dsar-response
/privacy-legal:pia-generation
```